Diego wrote one generic Go helper to process the results of his organization's Claude activity queries. It compiles for connector and skill data, but the compiler reports a type mismatch as soon as he passes it spending data.

The cause is that the beta organization analytics methods in the Anthropic Go SDK, found under `client.Beta.Organization.Analytics`, return two different page types. A page type is the wrapper that holds a paginated result.

- The `List` methods of `Summaries`, `Users`, `Apps.Chat.Projects`, `Projects`, `Connectors`, `Plugins`, `Skills` and `Artifacts` return `*pagination.PageCursor[...]`.
- The `List` methods of `Usage`, `Cost`, `UsageReport`, `UserUsageReport` and `CostReport` return `*pagination.ReportPageCursor[...]`.

Diego's helper accepts `*pagination.PageCursor[T]`, which matches `Skills.List` but not `Cost.List`, whose result is `*pagination.ReportPageCursor[anthropic.BetaAnalyticsCostItem]`. He fixes the build by adding a second helper that accepts `*pagination.ReportPageCursor[T]`.